**Questions and answers on Claude Code 2.1.348**

*Can a hook tell what was attached to a prompt?*
Yes. `UserPromptSubmit` hooks receive `attachments` in their input. It covers the images and documents sent with the prompt and supplies a file path for each image.

*Can a mod stop a prompt suggestion?*
It can decline one, because `ui.offer` now fires before a suggestion is generated as well. Matching `place: "toast"` limits a mod to toasts.

*Why is the diff of a notebook empty?*
If the repository's own git filters change a file, as `nbstripout` does for notebooks, diff views show no content for it. This holds in sandboxed, cloud and Remote Control sessions.

*Does VS Code list files that Claude changed with Bash commands?*
Review Session Changes includes them when Claude was in auto or bypass permissions mode. The project has to be a Git repository.

*How do the new fullscreen keys work?*
`Shift+Left` at an empty prompt brings up a cursor to select text from, and `Ctrl+]` opens the link beneath that cursor. Screen reader mode got a keyboard addition too: choose an option in a permission prompt and press Tab for a note field.

*What did Claude Code on the web gain?*
Some cloud sessions have `/memory`, which displays the `CLAUDE.md` files loaded for the session. Some cloud and Remote Control sessions offer a Copy conversation button when copying a long one misses messages.